**Is there a separate fee for browser use?**

*Does Anthropic charge specially for the browser tool, or is it just tokens?*

Claude's browser use tool follows standard tool use pricing. The first cost comes from declaring it in the `tools` array of a Messages API request:

```json
{ "type": "browser_toolset_20260801" }
```

With its default members, that entry adds about 6,600 input tokens to the request. The figure is about 6,670 on Claude Sonnet 5 and about 6,610 on every other supported model. Those tokens pay for two things: the definitions of the member tools (27 by default, including `navigate`, `read_page` and `screenshot`) and the tool use system prompt. Screenshots and text that your application returns in tool results consume further tokens.